**From discovering an MCP tool to processing its result**

Three parties take part when a language model uses a tool over the Model Context Protocol: the LLM, the client and the server. In the 2026-07-28 message flow, the model makes the choice while the client exchanges messages with the server. Discovery comes first, then the model's selection, then invocation, and finally the client gives the server's result back to the model for processing. The discovery step is the client's `tools/list` request, and the invocation step is its `tools/call` request.